# How to call List Agent Versions on Amazon Bedrock with curl

This procedure retrieves the versions of a Managed Agents agent through the beta List Agent Versions endpoint of the Claude API on Amazon Bedrock.

**1. Set the variables for the URL.** `AWS_REGION` selects the regional Bedrock host, `bedrock.$AWS_REGION.amazonaws.com`. `AGENT_ID` fills the `agent_id` path parameter, a string holding the ID of the agent whose versions you want.

**2. Set the AWS credentials.** The request is authenticated with AWS SigV4 request signing. The command reads `AWS_ACCESS_KEY_ID`, `AWS_SECRET_ACCESS_KEY` and `AWS_SESSION_TOKEN`.

**3. Run the request.**

```bash
curl https://bedrock.$AWS_REGION.amazonaws.com/anthropic/v1/agents/$AGENT_ID/versions \
    -H 'anthropic-version: 2026-10-21' \
    -H 'anthropic-beta: managed-agents-2026-04-01' \
    --aws-sigv4 "aws:amz:$AWS_REGION:bedrock" \
    --user "$AWS_ACCESS_KEY_ID:$AWS_SECRET_ACCESS_KEY" \
    -H "x-amz-security-token: $AWS_SESSION_TOKEN"
```

Three lines of the command handle authentication. `--aws-sigv4 "aws:amz:$AWS_REGION:bedrock"` turns on signing and ends in `bedrock`. `--user` joins the access key ID and the secret access key with a colon. The session token travels in the `x-amz-security-token` header. The region appears twice, once in the hostname and once in the signing string, and both come from the same variable.

Two other lines set Anthropic headers, and the endpoint lists both as optional. `anthropic-version` is a string, sent here as `2026-10-21`. `anthropic-beta` is defined as an array of `AnthropicBeta` values, and this request sends the single value `managed-agents-2026-04-01`.